A wedding caterer's planning tool lets staff give guest lists to a Claude agent that drafts seating and menus. Someone adds the list for the wrong couple and wants it taken back out without ending the conversation.

Claude Managed Agents handles this by detaching a resource, which is an item such as a file attached to a session (a running conversation with an agent). In the Anthropic Go SDK the beta method is `client.Beta.Sessions.Resources.Delete`:

```go
// resource was returned earlier by client.Beta.Sessions.Resources.Add
if _, err := client.Beta.Sessions.Resources.Delete(ctx, resource.ID, anthropic.BetaSessionResourceDeleteParams{
    SessionID: session.ID,
}); err != nil {
    panic(err)
}
```

The argument order deserves attention. `Add` and `List` on the same namespace take the session ID right after the context, but `Delete` takes the resource ID (prefixed `sesrsc_`) in that position, and the session ID moves into the `SessionID` field of `BetaSessionResourceDeleteParams`.